**Q: I'd like to fork Anthropic's riv2025-long-horizon-coding-agent-demo into my own AWS account. I assume the required changes mean rewriting parts of the agent's logic?**

That assumption is mistaken. LEARNINGS.md says the repository contains hardcoded values and structural issues that must be changed before anyone other than the original author can use it, but it also says that all of them are configuration-level fixes and none require logic changes. Examples include the original account number in `bedrock_entrypoint.py` and the `us-east-1` region in GitHub Actions workflow files.

The repository was built for the AWS re:Invent 2025 demo and is archived. Its README advises treating the code as a starting point, not a production-ready template.